The happy-path pass criteria for smb-onboard, the setup skill in Anthropic's Small Business plugin, fix the order of the opening questions. Claude must ask about the owner's biggest day-to-day headaches before it names any tool category. It must then name the category, such as bookkeeping, and ask what the owner uses, and it must never propose a vendor. In the example transcript, the fictional owner Maria cites cash flow, Claude asks about her bookkeeping, and Maria is the one who says Xero.